Chen's team logs the results of tools served over MCP. Her logger handles results from the main agent correctly, but results from helper agents arrived in a different shape, so she wrote a second branch for them. After an upgrade, that branch receives an object where it expected a bare value.

This comes from a consistency change in the Claude Agent SDK for TypeScript. Version 0.3.232 changed subagent MCP `tool_result` frames whose result carries `_meta` to emit `tool_use_result` in this shape instead of as a bare value:

```ts
{ content, _meta }
```

That matches main-loop frames, so Chen can send these subagent frames through the code that already handles the main agent's results and read both `content` and `_meta`. The change applies to results that carry `_meta`, so her logger should check for the wrapped shape rather than assume it.